People who build something with AI often need a place to host it, a way to share it, some means of tracking it and a way to work on it with others. A plugin in the Claude marketplace covers those four jobs: hosting, sharing, tracking and collaborating. That plugin is Docfarm, found at claude.com/marketplace/plugins/docfarm, and it uses the slogan "Create with Claude, share with Docfarm."